**A clean check and a check that could not run**

A check that found nothing differs from one that never ran, so the two are listed apart. The maintenance-event correlation shows why: it runs only once the timeline's clocks are verified as aligned. Alongside it sit three other computed checks. SPC (statistical process control) drift covers the relevant characteristic over the current and preceding runs, using computed control limits and run rules. Clustering is reported against base rates for lot, shift, operator, machine and tool change. Recurrence comes from the search done at the nonconformance report's creation. Together they form Step 2 of the root-cause-capa skill in Anthropic's Claude for Manufacturing plugin.